Checks in risk detection, the self-hosted Claude Managed Agents feature in which Claude Haiku 5.5 reviews agent sessions for risky behavior, can start in two ways. They run daily on their own once risk detection is turned on. You can also start one immediately: open the console on your server and click **Run check**.